Someone who wants the same team workflow on hand while chatting with Claude, while running a task, and while working in Claude Code can package that workflow as a skill inside a Claude plugin. A skill holds instructions or know-how that shape how Claude works, and a plugin bundles skills with other components such as connectors. Because plugins function throughout Claude, the skills they contain show up in conversations, tasks, and Claude Code alike. Using plugins requires a paid plan: Pro, Max, Ultra, Team, or Enterprise.